During review, a security-minded engineer notices that a new attribute would leave a credential in Terraform's state file. Nothing breaks for existing users, so she is unsure how seriously to flag it and under what heading.

REVIEW.md of the Anthropic Terraform provider tells reviewers to report a stored credential as a blocking finding at Important severity (fix before merge), like a breaking change. The rule behind it is that a credential must not reach the state file or a saved plan. The exception is a pull request that says why the attribute cannot be write-only.

Her finding differs from a break report in two ways. It names the Secrets section of REVIEW.md instead of a break class, and it needs no case in `tools/tfcompat`, the tool behind the repository's `breaking-changes` CI job.